**A clearer label without changing the status code**

Ingrid administers an LLM gateway that answers `400` when an employee's budget is gone, and other internal tools depend on that status. Claude Desktop users in the Code tab see **Invalid request** and think they typed something wrong.

Claude Desktop 20.24353.0 or later recognizes one pattern in `429` and `400` errors. If the error's `type` is `budget_exceeded` and its message says "budget exceeded", Code shows **Spend limit reached** and the Claude tab shows **Stopped by a limit**. Both conditions must hold:

```json
{
  "type": "error",
  "error": {
    "type": "budget_exceeded",
    "message": "budget exceeded"
  }
}
```

Ingrid updates staff devices to 20.24353.0 or later and sends this body. If she later wants her own wording shown in a **Billing issue** card, the route is a `402` whose message avoids the phrase "budget exceeded".